**Auto mode and screenshots in Claude Cowork**

Auto mode ("Automatically approve") in Claude Cowork uses an automated check that reviews Claude's actions before they run. When Claude is using a browser or the user's computer, that check can see the latest screenshot. Anthropic can also keep a copy of the screenshot in its record of the check.